A game studio's localization tool collects everything from a Claude agent's translation run. The Go job lists the run's files and fetches each one, and on some of them it crashes with a 400 error.

With Claude Managed Agents, appearing in a session's file listing does not mean a file can be fetched. Every listed file has a `Downloadable` field, and a download fails with a 400 when that field is false. The loop should test it and skip those entries. In the Anthropic Go SDK, with the Managed Agents beta passed in `Betas`:

```go
files := client.Beta.Files.ListAutoPaging(ctx, anthropic.BetaFileListParams{
    ScopeID: anthropic.String(session.ID),
    Betas:   []anthropic.AnthropicBeta{anthropic.AnthropicBetaManagedAgents2026_04_01},
})
for files.Next() {
    f := files.Current()
    if !f.Downloadable {
        continue
    }
    // download f.ID here
}
if err := files.Err(); err != nil {
    panic(err)
}
```

Only files with `Downloadable` set to true reach the download step.